A solo developer's desktop note-taking app has reached the point where the user approves access and Zoom hands back a code. He still has no tokens and wants to know what the next request must contain.

This is the token-exchange step of PKCE (Proof Key for Code Exchange), described in the Zoom plugin's guide in the anthropics/knowledge-work-plugins repository. Earlier in the flow, the app generated a random secret called `code_verifier` and sent Zoom its SHA256 hash, the `code_challenge`, which Zoom stored. Now the app sends the authorization code together with the original verifier:

```
POST /oauth/token
  code={CODE}
  code_verifier={ORIGINAL}
```

Supplying the verifier proves that the app possesses it. Before returning tokens, Zoom checks that SHA256(code_verifier) equals the stored `code_challenge`. The developer therefore has to keep the same verifier from the authorization request until this exchange.